A team lead asks Marcus, an IT administrator at a design agency, to move a new hire from one access group to another. The membership is already defined in Terraform, and Marcus wonders whether editing one line will simply update the record.

It will not update in place. In the Anthropic Terraform provider (public beta), the `anthropic_beta_rbac_group_member` resource takes two required String arguments: `rbac_group_id`, the ID of the RBAC Group, and `user_id`, the ID of the User. Neither argument can be updated in place. If Marcus changes `rbac_group_id` to point at the new group, Terraform replaces the resource: it destroys the old membership and creates a new one. The same replacement happens if he changes `user_id`.

```terraform
resource "anthropic_beta_rbac_group_member" "example_beta_rbac_group_member" {
  rbac_group_id = anthropic_beta_rbac_group.example_beta_rbac_group.id
  user_id       = "user_01WxYzAbCdEfGhJkMnPqRsTu"
}
```